A TypeScript developer who wants Anthropic's first-party Claude API delivered through Google Cloud, with Google credentials doing the authentication, is looking for Claude Models on Google Cloud (Anthropic managed). The whole Anthropic API surface is available this way, and the credential on each request is a Google bearer token. The npm library that gives access to it is `@anthropic-ai/google-cloud-sdk`.